The seconds a person spends composing a question can be put to work in a Claude API application. If the large context that the question will refer to is already known, the app can have it written to the prompt cache during those seconds, so cache creation overlaps with user input instead of following it. The user then waits less for the first token of the answer, a delay known as time-to-first-token or TTFT. Anthropic's Claude Cookbook described this technique on May 15, 2025 under the name speculative prompt caching.